Fourthwall, whose plugin appears in the Claude marketplace, says in its listing that it "handles the hard parts" of selling custom merch. The listing names five of them: manufacturing, fulfillment, shipping, customer support and sales tax. It also makes three claims about cost and stock, stating that there are no upfront costs, no inventory and no monthly fees.